Two weeks with Claude Code was enough for Brendan MacLean to finish a year-long Skyline project abandoned when its developer departed, and Claude co-authored every final commit. Developers rotate often in an academic lab like the MacCoss Lab, and by his account unfinished efforts in that state had typically been thrown away. The rescued feature lists all files related to a document, monitors the file system and supports drag-and-drop organization. It is Skyline's Files View panel.